**Stopping pushed events from an MCP server**

To end a push subscription under SEP-3415, the Model Context Protocol Events extension proposal created 2026-10-05, a Streamable HTTP client simply aborts the `events/stream` request stream. The abort is the terminal signal, and no result follows. Once a subscription is cancelled on any transport, the server is required to halt delivery and free its resources. Stdio has no connection to close, and a final `StreamEventsResult` there is allowed yet usually absent, since the core protocol says servers SHOULD NOT answer cancelled requests. The stdio client names the request by `requestId` in `notifications/cancelled`.